**`meeting_assistant_id` and `claude_project_id` on `meeting_notes_distributed`**

The `meeting_notes_distributed` activity in the Claude API's compliance feed (`GET /v1/compliance/activities`) carries two string identifiers. `meeting_assistant_id` is the tagged ID of the run of the Claude Meetings assistant whose notes these are, such as "mtas_01HX...". `claude_project_id` is the tagged ID of the Claude project the meeting's notes are written to, such as "claude_proj_01HX...", and it is the same project that the meeting's other records name.

```json
{
  "type": "meeting_notes_distributed",
  "meeting_assistant_id": "mtas_01HX...",
  "claude_project_id": "claude_proj_01HX..."
}
```